**Quick one: what kinds of tools can the Engineering plugin (anthropics/knowledge-work-plugins) connect to?**

Seven categories. Each has a placeholder, written with two leading tildes, that the plugin's files use to mean whatever tool you connected for that purpose:

- Chat: `~~chat`
- Source control: `~~source control`
- Project tracker: `~~project tracker`
- Knowledge base: `~~knowledge base`
- Monitoring: `~~monitoring`
- Incident management: `~~incident management`
- CI/CD: `~~CI/CD`

The placeholders keep the spaces and capitalization shown here, so `~~CI/CD` is uppercase while the other six are lowercase. All seven appear in the connector table of the plugin's CONNECTORS.md file, next to the MCP servers included for each category and the other products suggested for it.